**Q: I assume a shared skills repo like Emergent's only works if every context file is kept perfectly current. Isn't that how they run it?**

It isn't. Mukund Jha, co-founder and CEO of Emergent, said in "The Claude Code guide for startups" (August 20, 2026) that "it is ok to live with slightly outdated context files as long as the agent can quickly verify and course correct." The tolerance depends on that condition. Jha said Emergent keeps a GitHub repo of Claude Code skills (reusable instruction files) that works as a shared knowledge base. It quickly bootstraps a Claude Code session with known Emergent details, such as database and data warehouse location, some schema information and overall company context.